# Anatomy of the AI Tool Handoff Summary

The `ai-tool-handoff` skill, part of the corporate-legal plugin in Anthropic's claude-for-legal repository, passes high-volume clause extraction to a bulk-review tool such as Luminance or Kira and then checks what comes back. Its written product is an "AI Tool Handoff Summary", prepared for each category of documents from this template:

```markdown
## AI Tool Handoff Summary — [Category]

**Tool:** [Luminance / Kira]
**Documents processed:** [N]
**Extraction targets:** [clause types]

### QA

**Trust level:** [per `~/.claude/plugins/config/claude-for-legal/corporate-legal/CLAUDE.md`]
**Sample size:** [N] docs spot-checked
**Error rate:** [X]% — [Accepted / Widened sample / Full re-review triggered]

### Results

| Clause type | Docs flagged | After judgment layer | Material |
|---|---|---|---|
| Change of control | [N] | [N actually triggered by deal structure] | [N above threshold] |
| Assignment | [N] | [N] | [N] |

**→ [N] findings added to diligence issues**
**→ [N] consents added to closing checklist**
```

The header identifies the job: which tool did the extraction, how many documents it processed and which clause types it was asked to find.

Under QA, short for quality assurance, the summary shows how the tool's output was tested. The trust level, a setting for how much checking that output receives, is taken from the CLAUDE.md practice profile. Beside it are the count of spot-checked documents and an error rate carrying one of three outcomes: Accepted, Widened sample or Full re-review triggered.

The Results table has one row per clause type and three counts. "Docs flagged" is the tool's own tally. "After judgment layer" is what remains once the flagged clauses have been assessed against the deal, which for change of control means those that the deal structure actually triggers. "Material" counts, for change of control, those above the materiality threshold.

Two final lines report downstream effects: findings added to diligence issues and consents added to the closing checklist.